A paralegal at a medical device maker is tired of compiling patent lists by hand and pasting them in, and asks what would change if the team linked its research and file services to the `ip-legal` plugin from Anthropic's claude-for-legal repository. The gain depends on which service is connected.

With patent research connected, the freedom-to-operate (FTO) and prior-art skills pull references automatically instead of relying on user-supplied lists, which addresses the paralegal's complaint. With a case-law tool connected, the clearance and infringement-triage skills verify precedent and check whether a cited case is still good law. With Google Drive or Slack connected, portfolio exports, cease-and-desist (C&D) templates and enforcement-log updates route through the channel the user designated. The plugin's connectors are configured in `.mcp.json`.